**Q: What goes into the first table, the one describing participants at the start, when the clinical-trial-protocol skill from Anthropic's life-sciences repository drafts a protocol?**

That is Table 1, Baseline Characteristics by Treatment Arm, specified in section 9.4.5. Its purpose is to demonstrate that the treatment groups are comparable at baseline. It uses the intent-to-treat (ITT) population, which is all randomized participants analyzed by their randomized assignment.

Five groups of variables appear: demographics, disease characteristics, prior treatments, baseline efficacy measures and baseline laboratory values. The table has three columns, labeled Intervention Arm, Control Arm and Total. Continuous variables are presented as mean ± SD (standard deviation) and median (range), while categorical variables are presented as n (%), a count with its percentage.